Two outside events hint at whether an account has money to spend. After a funding announcement, new budget is probably available, and a congratulatory message is the recommended approach; when a company hires for relevant roles, its team is growing and a budget exists. Press mentions and company news serve another purpose, giving a rep a good hook for outreach. These 3rd-party intent signals are interpreted in signals-guide.md, which sits in the account-research skill of the Common Room plugin.